**Example `WWW-Authenticate` challenge from an MCP server**

The `WWW-Authenticate` header below shows how a Model Context Protocol (MCP) server reports insufficient scope under the 2026-07-28 authorization specification for HTTP-based transports. It accompanies a 403 status and uses the `Bearer` scheme. Here `scope` names `files:write` as the needed permission, `resource_metadata` gives the URI of the Protected Resource Metadata document, and the optional `error_description` explains the failure in plain words.

```http
HTTP/1.1 403 Forbidden
WWW-Authenticate: Bearer error="insufficient_scope",
                         scope="files:write",
                         resource_metadata="https://mcp.example.com/.well-known/oauth-protected-resource",
                         error_description="File write permission required for this operation"
```